A user turning a skill on or off for their account leaves a record in the Claude Compliance API's activity feed, read with `GET /v1/compliance/activities`. That record can name the skill by `skill_id` and `skill_name`, but it does not report the skill's version, owner or scope, since `skill_version`, `owner_user_id` and `scope` are not part of it. Turning a skill on is logged as `claude_skill_enabled`, and turning it off as `claude_skill_disabled`; skills working as plugins use `claude_plugin_enabled` and `claude_plugin_disabled` in their place.